`claude ultrareview [target]` is a subcommand added in Claude Code 2.1.120. It runs the `/ultrareview` slash command non-interactively, so it can be called from CI or from scripts. Findings are printed to stdout, and the `--json` flag gives raw output. The command exits with code 0 on completion and code 1 on failure.

```bash
claude ultrareview [target]
```